A finance lecturer wants a quick way to tell whether the grid showing share price under different discount and growth rates was built correctly.

The dcf-model skill in Anthropic's financial-services repository builds that check into its sensitivity tables. Each table has an odd number of rows and columns, 5×5 as standard and sometimes 7×7, which guarantees a true center cell. The middle row and column headers must exactly equal the model's base assumptions. If base WACC (the discount rate) is 9.0%, the middle row is 9.0%, and if terminal growth is 3.0%, the middle column is 3.0%.

The center cell must then equal the model's implied share price, and that match is the sanity check. The skill has the cell highlighted with medium-blue fill (`#BDD7EE`) and bold font so the base case is immediately visible.